**Think twice before putting a checkmark on a stage**

Marking "Read the contracts" as done just because the stage closed can mislead users. In the Claude Managed Agents beta, a stage (phase) of a workflow run, one execution of an agent-written multi-agent program, closes either because the workflow moved on or because the run ended while it was open. Every started phase gets closed ahead of `workflow_run.status_ended`, finished or not. The closing event, which stays silent about whether the work completed, is `workflow_run.phase_ended`.